A graduate student reviewing an old conference talk sees headings that read like sentences with full stops, paragraphs centered down the middle, and titles barely larger than the text beneath them. He wants to know how a new deck made with Claude would handle text.

Three rules in the pptx skill answer him. That skill is a folder of PowerPoint instructions for Claude in Anthropic's anthropics/skills GitHub repository, and it lists these among common mistakes to avoid:

- A slide title does not end with a period.
- Paragraphs and lists are left-aligned, and only titles are centered.
- Titles are 36pt or larger, because they need that size contrast to stand out from 14-16pt body text.

Applied to his talk, a heading such as his main finding would appear at 36pt or more without a final period, above left-aligned bullets at 14-16pt.